**Calling Delete a Credential with curl**

Delete a Credential, a beta endpoint of the Claude API, can be called with curl against `api.anthropic.com`. `$VAULT_ID` holds the identifier of the vault, `$CREDENTIAL_ID` holds the identifier of the credential to remove, and `$ANTHROPIC_API_KEY` is sent as a bearer token:

```bash
curl https://api.anthropic.com/v1/vaults/$VAULT_ID/credentials/$CREDENTIAL_ID \
    -X DELETE \
    -H 'anthropic-version: 2026-10-21' \
    -H 'anthropic-beta: managed-agents-2026-04-01' \
    -H "Authorization: Bearer $ANTHROPIC_API_KEY"
```